**Add folder in the Claude desktop app**

Add folder is an option in the + menu of the Claude desktop app, available on paid plans. It hands Claude a whole folder on the computer. Claude can read from that folder and also save into it. Add folder takes the place of uploading files one at a time when a task involves the contents of a folder.